**Before and after: removing a literal key from Go client setup**

A small Go tool that calls the Claude API began with this line:

```go
client := anthropic.NewClient(option.WithAPIKey("your-api-key"))
```

The author had typed a working key in place of the placeholder and ran the tool only on a development machine.

**What is wrong.** An API key does not belong in source code. `option.WithAPIKey` has a narrow job in Anthropic's Go SDK: it is for the case where one specific key must be injected. Local development is better served by letting the client discover credentials.

**After, first version.**

```go
client := anthropic.NewClient()
```

With an empty argument list, the constructor looks to the environment. Any of three things can supply credentials: the variable `ANTHROPIC_API_KEY`, the variable `ANTHROPIC_AUTH_TOKEN`, or a profile created by running `ant auth login`. The developer sets up one of them outside the code.

**After, second version.** Later the author switched to a key that is not scoped to one workspace. Such a key calls for the workspace id to be given at initialization, in the `anthropic-workspace-id` header:

```go
import (
    "github.com/anthropics/anthropic-sdk-go/v2"
    "github.com/anthropics/anthropic-sdk-go/v2/option"
)

client := anthropic.NewClient(option.WithHeader("anthropic-workspace-id", "wrkspc_..."))
```

The string `wrkspc_...` stands for the real workspace id.

**Where the helpers come from.** Neither `WithHeader` nor `WithAPIKey` is in the main `anthropic` package. Both belong to `option`, the second import above, and whatever they return is handed to `anthropic.NewClient` as an argument.